**Q: How does Claude find out what shape my JSON should have? Do I register a format somewhere, or describe it in the prompt?**

With structured outputs on Claude Platform, the shape travels with the request. You write a JSON schema (a machine-readable description of the fields and types you expect), send it along with your messages, and Claude's response follows that schema. In the Anthropic Python SDK, a Pydantic class can define it:

```python
from pydantic import BaseModel

client = Anthropic()

class Payload(BaseModel):
    message: str

response = client.messages.parse(
    model="claude-opus-5-6",
    max_tokens=1024,
    output_format=Payload,
    messages=[{"role": "user", "content": "Write a short welcome message."}],
)
```

The prompt here says what to write, and the schema passed as `output_format` sets the form of the answer. Structured outputs are a stable feature on the Claude API.